Tomasz manages legal operations for a software company and wants to know whether anything will be installed before he has had a chance to read about it.

The `/cold-start-interview` workflow of the legal-builder-hub plugin, in Anthropic's claude-for-legal repository, places his choice ahead of installation. It instructs Claude to begin with Part 0, a role and integration check. Next come the five questions, which cover practice type, industry, team and tooling comfort. Claude then matches the resulting profile to skills in the registry and recommends a starter pack. For every recommended skill, Claude shows a summary of its SKILL.md file, and the user picks. Only after that does Claude install the picked skills.

Tomasz will therefore see a summary of each suggestion first, and the skills that get installed are the ones he selects.